A fourth-grade teacher adapting a lesson on local government asks where Claude gets the earlier skills his students should already have and the later ones the lesson leads toward.

For social studies, those do not come from a lookup. The Learning Commons Knowledge Graph, a connector that gives Claude academic standards, includes a tool called `find_standards_progression_from_standard`, but it does not return data for social studies standards. The `k12-lesson-differentiation` skill in Anthropic's k12-teacher-skills repository, which builds below, at and above proficiency versions of a lesson, therefore tells Claude not to call that tool for this subject.

Claude is instead to source the prerequisite and forward standards from knowledge of the state standards' vertical alignment, meaning how standards line up across grades. The skill's example is adjacent-grade standards in the same strand, which for this teacher could mean the third- and fifth-grade standards.